**One install or two before tracing Claude calls**

How much has to be installed before Claude requests can be traced depends on the application. If the OpenTelemetry SDK is already in use, bringing the Anthropic SDK to its latest version is the only install. If not, the OpenTelemetry SDK is added as well, with a console exporter for printing spans. This holds across Rust, Ruby, PHP, Java, Go, C#, TypeScript and Python, and it forms the first step of OpenTelemetry setup for the Anthropic SDK.